# Decision guide: which Claude Code limit to change

Several Claude Code environment variables bound tokens or attempts. Match the need to the variable.

| Need | Variable | When unset |
|---|---|---|
| Control when MCP (Model Context Protocol) tools load | `ENABLE_TOOL_SEARCH` | Tools are deferred, apart from cases that keep tool search off |
| Allow larger or smaller MCP tool responses | `MAX_MCP_OUTPUT_TOKENS` | 25000 tokens |
| Fix the extended thinking budget | `MAX_THINKING_TOKENS` | One token below the request's max output tokens |
| Change attempts at schema-valid output | `MAX_STRUCTURED_OUTPUT_RETRIES` | 5 attempts |

**Tool definitions.** Choose `false` to load every tool upfront and `true` for the same deferral as unset. Choose `auto` to start tool search only once definitions reach 10% of the context window, or `auto:N` for another threshold, such as `auto:5` for 5%.

**Tool responses.** A tool that declares `anthropic/maxResultSizeChars` uses that character limit for text, while its images still fall under `MAX_MCP_OUTPUT_TOKENS`. For a tool without the annotation, raising the variable won't stop a successful text result over 50,000 characters from being saved to a file.

**Thinking.** `MAX_THINKING_TOKENS` applies to models that aren't using adaptive reasoning. Claude Code keeps the budget no lower than 1,024 and no higher than one token under max output tokens; `CLAUDE_CODE_MAX_OUTPUT_TOKENS` relates to that ceiling. A value of `0` disables thinking on the Anthropic API for models that allow it.

**Structured output.** The cap covers responses that fail `--json-schema` validation in non-interactive `-p` mode, and workflow subagents whose structured output fails validation. Five means a first attempt plus four retries, after which the `-p` run fails.